**Keeping the API key out of Ruby source code during local development**

For local work with Claude Managed Agents in Ruby, a key should not be hardcoded. The Anthropic Ruby SDK can find credentials on its own in three places: an `ANTHROPIC_API_KEY` environment variable, an `ANTHROPIC_AUTH_TOKEN` environment variable, or an `ant auth login` profile from the `ant` command-line tool. To get this lookup, construct the client and pass nothing to it:

```ruby
require "anthropic"

# Credentials come from the environment
client = Anthropic::Client.new
```

The no-argument constructor is the SDK's default way to initialize a client.